**Automatic caching on the Claude API**

Automatic caching is a form of prompt caching that is switched on with a single `cache_control` field at the top level of the request, outside every content block. The system chooses the breakpoint, which is the position where the cached prefix ends. It puts that breakpoint on the last cacheable block of the request, and it moves the breakpoint forward as the conversation grows. Some models and platforms do not offer automatic caching and reject the top-level field.

```json
{
  "cache_control": {"type": "ephemeral"},
  "messages": [
    {"role": "user", "content": "Summarize our plan so far."}
  ]
}
```